**Q: For the last segment, the safest move is a reference image of the subject already in the final pose, correct? That way it ends where I want.**

That breaks what the QuickDesign skill calls its cardinal rule for the closer, the final segment of a multi-segment video: don't use a "still life" reference image. A still-life reference shows the subject already in their final pose, such as lying down, fully relaxed, hands at sides, mouth closed. Given that image, the skill says, Seedance (QuickDesign's CLI offers Seedance 2.0) has nowhere to go, and it produces 11 seconds of frozen output that looks dead. The skill calls for a reference with the subject mid-gesture instead.